**My handler labels each Claude API 500 as `api_error` without parsing the body. A reviewer flagged it. What's the risk?**

You'll mislabel some timeouts. The `timeout_error` type is listed with status 504, but the Claude API also returns it with other status codes. One example is a 500 sent when a request reaches the server's time limit before the response starts. Errors come back as JSON with a top-level `error` object that always has a `type` and a `message`, so read `error.type` on a 500 before classifying it.

The distinction changes what you do next. An `api_error` is an unexpected failure inside Anthropic's systems. A `timeout_error` means the request timed out while processing, and for long-running Messages API requests the recommended remedy is the streaming Messages API.